# Worked example: tracing a declined debit card on a Claude purchase

Renée tries to pay Anthropic for Claude with her debit card, and the payment is declined. She reviews what she entered and what happened during the transaction.

**The location.** She opens Anthropic's list of supported billing locations and confirms that her card's billing address and its origin country are both eligible. The address is in the same country that the card comes from, so this check passes.

**The address text.** Next she compares the billing address she gave for the card with the address her bank has on file. Her bank lists the street as "Rue de l'Église", and she had typed "Rue de l'Eglise". A discrepancy as small as a missing accent mark or a misspelled street name can trigger a decline, so she corrects the address to match the bank's record.

**The authentication.** Her transaction required 3D Secure (3DS) verification, an authentication process that applies to some payments and must be completed successfully. It may involve typing a one-time password sent to the registered mobile device, or confirming the transaction through the bank's app or website. Renée finds that a one-time password had arrived on her phone and that she never entered it.

**The retry.** She attempts the payment again with the corrected address and enters the new one-time password. Had the card been declined again, she had two more things to try. She could complete the purchase with another payment method, such as her credit card. She could also wait and try later, since temporary technical issues or network disruptions sometimes cause declines that may resolve on their own.